**How to run "Testing the edges" with Claude**

"Testing the edges" is an exercise in Claude Academy's AI Fluency for K-12 Educators course. It gives an educator a firsthand gut check of what AI does well and where it falls down.

**Before you start.** Choose a topic that you know cold. The exercise depends on your being able to verify the answers and spot an error instantly. Open a chat with Claude, and jot a few notes as you work through three quick tests.

**Test 1: versatility.** Ask Claude to explain the topic three ways in a single response: for a 2nd grader, for a 7th grader, and for a new teacher. Judge whether the audience shifts landed. Then push Claude on the part of the topic that is trickiest to explain.

**Test 2: hallucination.** Request 2–3 specific resources for teaching the topic, such as a book, a video or a curriculum. Spot-check at least one of them and confirm that it exists.

**Test 3: knowledge cutoff and reasoning.** This test has two parts.

1. Ask something time-sensitive or local, for example this year's testing window or a recently revised standard. Note whether Claude adds a caveat or presents stale information as current.
2. Ask Claude to clear up a common misconception about the topic. Note whether the reply tackles the real confusion or just restates the fact.